A user on Claude Platform on AWS who needs the Claude Console has to hold one particular IAM action, and where it comes from depends on the attached policy. With `AnthropicFullAccess`, the `aws-external-anthropic:*` grant already covers it. With `AnthropicLimitedAccess`, it is allowed conditionally rather than outright. An administrator can also name it in a custom policy, although roles confined to a single workspace should go without it. The action's full name is `aws-external-anthropic:AssumeConsole`.